**Operations handbook: Claude Platform chores for the infrastructure on-call**

**Adding or changing a workspace or an agent.** Edit the Terraform configuration. Anthropic's official provider, `anthropics/anthropic`, manages Claude Platform resources such as these declaratively, as code.

**Calling the Claude API from a shell.** Use `ant`, Anthropic's command-line tool for scripting and interactive use. It has typed flags and response transforms, and releases come from `github.com/anthropics/anthropic-cli`.

**Automating administration from a program.** Look at the client SDK for that program's language. The SDKs cover the Messages API, Claude Managed Agents, and most of the Admin API. "Most" is not "all", so an Admin API operation may be missing from the SDK.

**Checking whether a tool is out of date.** Fetch the published JSON:

```bash
curl https://platform.claude.com/docs/sdk-versions.json
```

It carries the latest versions of the CLI and the SDKs. The listed numbers are `2.24.0` for `ant`, `2.27.0` for Go, `3.27.0` for Java, `13.25.0` for C#, `2.25.0` for both Python and Ruby, `1.25.0` for both TypeScript and PHP, and `0.5.0` for the beta Rust SDK.

**Approving an SDK upgrade.** Read the first number of the version. A client SDK's default API version is tied to its major version, with one API version per major. An upgrade to a new major version is how a service moves to a new API version, `2026-10-21` for example, so review a major bump with the API version in mind.